On Monday, Aisha finds no error report for her university's course-registration app. She recalls that a colleague tidied up old app permissions on Friday. Her report comes from the Sentry triage quickstart for Claude Managed Agents in anthropics/claude-quickstarts, where a vault credential stores Sentry MCP's access and refresh tokens and Anthropic trades the refresh token for new access when needed.

Re-authentication becomes necessary when that exchange stops succeeding. There are three causes: the grant was revoked in Sentry, the upstream Sentry session behind it lapsed, or the refresh token was rejected. A revoked grant would fit Aisha's Friday cleanup.

Two signals follow. The next run fails with `mcp_authentication_failed_error`, and the event `vault_credential.refresh_failed` is emitted to any webhook she has registered. The remedy is to archive the credential and re-run `./agents/setup.sh`.